**Q: Files instead of issues for MCP SEPs. What does that gain anyone?**

SEP-1850, accepted on 2025-11-28, listed several gains for the Model Context Protocol (MCP) project from storing its proposals (SEPs) as markdown files. Each SEP sits in version control next to the specification itself. Reviewers get the review tooling, history and searchability that come with Git. All discussion surfaces in one place, the pull request thread. Labels on the pull request work together with the status recorded in the file, which makes SEPs easier to discover.

SEP-1850 also tied each SEP number to its pull request, which removed manual bookkeeping. These points answered the earlier issue-based process, where content was scattered and status was hard to follow.